Members of a climbing gym chain check in at four locations. The developer of its staff assistant wants Claude to fetch all four counts in one script rather than one conversation turn each.

Programmatic tool calling does this with two entries in the `tools` array. One is the code execution tool, at version `code_execution_20260120` or later. The other is the custom tool, with `name`, `description`, `input_schema` and `allowed_callers`. In the Python SDK:

```python
client = anthropic.Anthropic()

response = client.messages.create(
    model="claude-opus-5-6",
    max_tokens=4096,
    messages=[{"role": "user", "content": "Which of our four gyms was busiest?"}],
    tools=[
        {"type": "code_execution_20260120", "name": "code_execution"},
        {
            "name": "get_checkins",
            "description": "Return check-ins for one gym as JSON objects.",
            "input_schema": {
                "type": "object",
                "properties": {"gym": {"type": "string"}},
                "required": ["gym"],
            },
            "allowed_callers": ["code_execution_20260120"],
        },
    ],
)
```

The first entry gives Claude a sandboxed container to run code in, and `allowed_callers` makes `get_checkins` callable from that code. The model must support the feature, which Claude Haiku 4.5 does not.